Messages between Claude Code sessions could fail without the sender knowing before version 2.1.238. A refusal by a session on the same machine, for example one set to `crossSessionInbound: "refuse"`, looked like a success, and messages dropped for a rate limit or full queue vanished silently. Since 2.1.238, the sender sees "refused" in the first case and is told by the receiving session in the second. Both fixes are to cross-session messaging.